**Claude goes silent during a spoken conversation**

A spoken chat in which Claude no longer answers calls for three checks. The account may have hit its usage limits, which spoken conversations draw on under the user's subscription plan. The internet connection may be unstable and should be confirmed. Exiting the spoken session and starting it again is also worth trying. These steps cover an unresponsive session in Claude voice mode, the beta feature offered on Free, Pro, Max, Team, and Enterprise plans.